**Why Claude can't edit or create a file under a read-denied path**

If Claude Code refuses to edit a file, or to create a new one, on a path that has no edit-specific deny rule, a read restriction may be the cause. Claude must be able to read back whatever the Edit and Write tools change, so both are blocked wherever a `Read(...)` deny rule such as `Read(~/secrets/**)` matches. The check on the Write tool needs Claude Code v2.1.228 or newer.